**Audit worksheet: five rows to fill in for a Claude API application**

Complete this worksheet with the request-building code open, plus logged `response.usage` data if the application keeps it. The last column shows sample entries for a product-catalog service.

| Row | Question | Where to look | Sample entry |
|---|---|---|---|
| Repeated input | Is documentation or a manual inlined into every request? How many tokens are tool schemas, and does each request need each tool? | Request code | Style manual sent on every call; all tools always attached |
| Caching | Are `cache_control` breakpoints present? | Request code, then `cache_read_input_tokens` and `cache_creation_input_tokens` | No breakpoints found |
| Latency tolerance | Does a user wait on every response, or can some work be batched? | Call sites | Chat is interactive; nightly description rewrites can batch |
| Price modifiers | Is `speed`, `inference_geo` or another premium-billed parameter set? | Request code, then current pricing | `speed` set on the chat path |
| Refusals | What share of responses ends in `stop_reason: "refusal"`? | Response logs | Not yet logged |

Two rows need particular care because token counts reveal neither. A price modifier bills a request at a premium over the standard rate, so it has to be found in the parameters and priced from Anthropic's current rates. Some refusals are billed, and a meaningful share of them deserves a separate line item in the profile.

On the caching row, write down both the breakpoints in the code and the observed field values, since only the values describe what happens in practice. On the latency row, remember that batch processing adds latency, which is why the question turns on whether someone is waiting.